When approving each file edit in Claude Code slows you down, there is a permission mode that lets edits flow through unasked while keeping a check on most shell activity. Common filesystem Bash commands, including `mkdir`, `mv` and `cp`, also run without a question, but other shell commands still wait for your go-ahead. This mode is called acceptEdits, and Shift+Tab cycles to it along with default and plan.